**Q: Why would a design tool in my Binder Gauntlet cluster job try to download its weights when they're already in the image?**

The troubleshooting table in the Binder Gauntlet cluster guide (anthropics/life-sciences) gives two likely causes for a tool that cannot find its weights or tries to download them. Either the weights path inside the image differs from what `TOOLS.md` says, or the tool defaults to fetching. `TOOLS.md` is the file where you record what went into the image and how each tool is called inside it.

The fix is to correct `TOOLS.md` and point the tool's weights or cache variable at the baked-in path. In this setup the weights go in at build time so that no job downloads anything.